**Why a ban on one website makes a narrow rubric line**

A grading rule that names a single domain covers that domain and nothing else. If the owner of a Claude-powered research tool says "it shouldn't cite Wikipedia" and the eval's rubric copies those words, an answer that cites some other weak site still passes. The concern underneath the remark is the trustworthiness of citations, so the criterion should read "cites credible sources". This rewriting step, applied to every criterion in the rubric, is called generalizing to the principle.